Starting a new Claude Code session in the location that an error suggests is the fix when Claude repeatedly can't use tools in its working folder, or when something repeatedly goes unrun because it can't be verified. The advice is for cases where the problem keeps recurring. Look for one of these texts: `Claude can't use tools in its working folder`, `Claude couldn't use a tool in its working folder`, or `can't be verified and was not run`.